Two data centers serve a podcast network's editing staff, and Claude currently reaches the episode-archive tools from only one. The plan is to copy the configuration unchanged to a cluster in the second data center.

A Claude Enterprise MCP tunnel can have another Helm install, and most of the copy is correct: the new `values.yaml` keeps the tunnel ID, domain and routes of the existing tunnel. The replica count must change. All installs of one tunnel together should run no more than three tunnel clients, and each pod runs one. `gateway.replicaCount` defaults to 2, so two default installs would total four.

With the first cluster at the default, the second gets a single replica:

```yaml
gateway:
  replicaCount: 1
```

This key goes under the file's `gateway` block and brings the total to three.